**Q: Screen sharing in the Zoom Video SDK on Windows: which structs cover share options and the cursor position?**

Share options are in `ZoomVideoSDKShareOption`, and cursor information is in `ZoomVideoSDKShareCursorData`. The first has two boolean fields, `isWithDeviceAudio` and `isOptimizeForSharedVideo`. The second includes two integer fields, `x` and `y`. The Zoom plugin's Windows API reference in anthropics/knowledge-work-plugins shows them like this:

```cpp
struct ZoomVideoSDKShareOption {
    bool isWithDeviceAudio;
    bool isOptimizeForSharedVideo;
};

struct ZoomVideoSDKShareCursorData {
    int x;
    int y;
    // Cursor information
};
```

Only `x` and `y` are spelled out for the cursor struct, followed by a "Cursor information" comment. Screen sharing itself is controlled through the helper returned by `getShareHelper()` on `IZoomVideoSDK`, the SDK's main interface.